A feature that the developer of a museum audio-guide app read about for the Claude API turns out to be absent where she calls Claude, which is Amazon Bedrock. A colleague mentions a second AWS route, Claude Platform on AWS, and she wonders why it would be any different, since both involve AWS.

The difference is the operator. Bedrock is partner-operated: AWS runs the service, release schedules vary, and only a subset of features is offered. Claude Platform on AWS is operated by Anthropic, which offers the Claude Developer Platform through AWS infrastructure, and so its API surface matches the first-party API with same-day parity.

She should still check her particular feature, because Claude Platform on AWS has some per-feature exceptions. If she switches, the model IDs change too: Bedrock's IDs start with `anthropic.`, while Claude Platform on AWS takes bare strings such as `claude-sonnet-5-6`.